Pressmaster, also written Pressmaster.ai, is a North American software startup that builds on the Claude Platform. Its product draws out the thinking of founders and executives and turns it into thought leadership content for the channels where those leaders publish. Anthropic's case study on the company describes the bet behind it: the valuable part of content was never the writing itself but the thinking behind it, and the right AI system could extract that thinking and render it faithfully.